Asking at the start and stamping a pull request was all Boris Cherny contributed to an experiment he described on Office Hours with Ramp; "the rest was just Claude." Claude built the experiment, landed its PR, set itself a reminder through a routine to verify balanced exposures the following day, raised the exposure, and perhaps two weeks or so afterward opened a further PR shipping a variant. Cherny, Claude Code's creator, contrasted this vertical slice with the horizontal one covered by loops, and named his team's tool for it: Claude Tag.